Claude Design carries a feature from idea to implementation in four stages. A PM describes the feature in a conversation, for example a notification center with filtering and bulk actions. Claude builds a first prototype from the organization's design system, its stored colors, type and components, and a designer refines it on the artboards. The PM shares the design for an async review, where the team plays the prototype and comments. An engineer then opens it in Claude Code and asks Claude to implement it.